# Review comments on a CMEK rollout plan for Claude Platform on AWS

A colleague drafted a plan for customer-managed encryption keys (CMEK), the feature in which a key in the team's AWS KMS protects data that Anthropic stores. Each draft line below is followed by the reviewer's reply.

**Draft: "Put our Anthropic organization ID in the key policy."**
That step belongs to Claude Platform and Claude Enterprise. We are on Claude Platform on AWS, where the key policy identifies our AWS account instead.

**Draft: "List the workspaces in the policy using their `wrkspc_` IDs."**
Please change the identifier. An AWS KMS key policy names workspaces by compartment ID, a UUID that Anthropic gives each workspace for encryption. It is separate from the `wrkspc_` workspace ID.

**Draft: "Attach the key to the production workspace, and our history will be covered."**
The history will stay as it is. Prior chats, files, and sessions remain under Anthropic's key with no re-encryption. Production is also in use, so the key might take as long as a day to apply, and anything written in that gap remains under Anthropic's key too. I suggest following Anthropic's recommendation of a new workspace, with the key attached before any request, so that it applies from the first one.

**Draft: "Alert on every error in CloudTrail."**
The cloud audit log can capture every operation Anthropic performs with our key, but certain AWS CloudTrail entries are expected errors. The alert should account for those.